**Programmatic tool calling: which pricing and which limits apply**

Programmatic tool calling inherits its billing from one feature and its limits from another. The Claude API feature, which lets Claude call tools from code using the code execution tool (`code_execution_20260120` or later), is priced the same way as code execution. Its rate limits are the ones that govern regular tool calls. Each call that the code makes counts toward those limits individually, so a single code execution that invokes a tool many times registers as many calls.